**Interface specification: a session detail screen for Claude Managed Agents**

This specification covers an internal admin screen that shows one Claude Managed Agents session, its costs and its lifecycle buttons.

**Header: total cost.** Take the number from the session object's `usage` field, or from the latest `session.usage` event, which holds the same session-wide totals. The session figure is the authoritative one, so label it "Session total".

**Header: budget.** When a budget is set, `session.usage` echoes it as `budget`. The amount is in cents, so `"500"` must render as $5. Hide the element for sessions that have no budget.

**Thread table.** Each row shows `list_cost` and `active_seconds` from that thread's own `usage`. Leave out a sum row, because the thread costs do not add up to the header. Place this tooltip on the cost column: "The session total also includes session running time, and every figure is rounded independently."

**Buttons.** The default state after a run is to do nothing, since a session left in place serves as the debugging record in the Console session viewer. Archive and Delete act only on an explicit request from the user, so both open a confirmation dialog.

| Button | SDK call | Dialog text |
| --- | --- | --- |
| Archive | `client.beta.sessions.archive(sessionId)` | "The session becomes read-only. There is no unarchive." |
| Delete | `client.beta.sessions.delete(sessionId)` | "Deletion is permanent." |

No Undo or Restore control may appear, because neither call can be reversed.

**Linked resources.** If the screen also offers archiving for the session's agent or environment, its dialog must state two things: the action is permanent, and new sessions will be unable to reference the archived resource.